A backend developer at a logistics firm runs MySQL and keeps wishing the database could do something it lacks out of the box. She wonders whether Claude can help her add that capability and also get a suitable server running. The Claude marketplace lists a plugin for this called VillageSQL Skills, found under the page slug `vsql-extension-builder`. VillageSQL is MySQL with extensions, and the plugin supplies skills for working with it. Two jobs are named in its summary: building extensions end-to-end, which includes porting existing PostgreSQL extensions to MySQL, and installing VillageSQL Server. She adds it from the listing's "Add to Claude" button, then invokes the builder skill with a short description of the extension she wants.